`settings.environment_id` is the subject of three error codes in the Claude Tag API (beta, Claude Enterprise organizations only). `environment_not_found` (`404`) means that the value names no environment or runner pool that the organization can use there, so correct the setting, not the ID in the path. `environment_archived` (`400`) means that the environment is archived, so name an active one. `runner_pool_restricted` (`400`) means that a restricted runner pool is involved, so an organization owner has to make the change in claude.ai.